An event planner named Tomás asks a colleague whether Claude can do more than answer his messages one at a time. His jobs have many steps, and he would like to pass off a whole one instead of steering each part through conversation.

His colleague points him to Cowork. Anthropic describes Cowork as "the mode of Claude that goes beyond chat to delegate real, multi-step work." That wording separates two kinds of use: chatting with Claude, and delegating a piece of work to it end-to-end. Tomás wants the second kind. The description appears on the page for Anthropic's on-demand webinar "Cowork Workshop: Foundations," a one-hour, hands-on introduction that explains what Cowork is, shows how to hand it a first task, and goes from setup to a finished deliverable.